**Four mistaken beliefs about Claude's fast mode, corrected**

*"Fast mode swaps in a smaller model."* It does not. Fast mode on Claude Platform serves the model that the request names, on a faster inference configuration. A fast mode request to Claude Opus 5.5 is answered by Claude Opus 5.5, with the same intelligence and capabilities that it has at standard speed.

*"The first words will appear sooner."* Two measurements describe a model's speed. Time to first token (TTFT) is the wait before any output arrives, and output tokens per second (OTPS) is the rate at which the response is generated. Fast mode raises OTPS, by up to 2.5x compared with standard speed, and its benefit does not extend to TTFT. It works with streaming messages, and a streamed response is where the higher OTPS is easiest to see.

*"Supported models run this way automatically, at no extra cost."* Fast mode is opt-in and is billed at premium pricing. A Messages API request asks for it by setting `speed: "fast"`. The 2.5x figure is an upper bound, and it applies only to Claude models that support the feature.

*"A different speed means different data retention."* Fast mode requests go to the same Messages API endpoint as other requests, with faster inference behind it. The feature is eligible for zero data retention (ZDR), and ZDR applies whichever speed the request sets. One qualification remains: restrictions apply to Covered Models.